An agency builds sites for four clients on four different front-end stacks, and each client has asked for Zoom meetings inside their pages. The lead engineer, Tomás, would rather not translate one generic example four times.

Zoom publishes a separate Meeting SDK sample for each stack under `github.com/zoom`. The React client's team can start from `meetingsdk-react-sample`, and the Angular project can use `meetingsdk-angular-sample`. For the Vue.js site there is `meetingsdk-vuejs-sample`, and the client with no framework at all is served by `meetingsdk-javascript-sample`, the vanilla JavaScript sample.

All four are listed in the Meeting SDK table of `skills/general/references/community-repos.md`, a reference file in the Zoom plugin of Anthropic's `knowledge-work-plugins` repository. Tomás can assign each developer the repository that matches the framework their project already uses.